**Lab exercise: Next and Back buttons for a list of agent sessions**

The Sessions API of Claude Managed Agents (in beta) lists sessions at `GET /v1/sessions`. The goal is a screen that shows 20 sessions at a time and moves in both directions.

*Step 1: load the first page.* List endpoints in the Claude API return one page per response, in a `data` array. The `limit` query parameter caps the items per page.

```
GET /v1/sessions?limit=20
```

*Step 2: wire up Next.* The response field `next_page` holds a cursor, an opaque value that you send back unchanged as the `page` query parameter. Disable the button when `next_page` is `null`, which means no more results.

```
GET /v1/sessions?limit=20&page=<next_page value>
```

*Step 3: wire up Back.* Send `prev_page` as `page` in the same way. This field is `null` on the first page. `GET /v1/sessions` is the only endpoint that returns it, so this button cannot be reused as is for other lists.

*Step 4: compare with the SDK iterator.* In Python, where `client` is a Claude SDK client, this loop follows `next_page` automatically:

```python
for session in client.beta.sessions.list():
    print(session)
```

The TypeScript form is `for await (const session of client.beta.sessions.list())`, and Ruby uses `client.beta.sessions.list.auto_paging_each`. Auto-pagination only moves forward, so Back still requires reading `prev_page` and passing it as `page` yourself.

*Extension.* If you adapt the screen to a list endpoint that supports sorting, its `order` parameter takes `asc` or `desc`. A cursor is valid only with the `order` that produced it, so drop saved cursors when the user flips the direction.